Did the clone fail, or did it never start? That question splits the diagnosis of a missing repository in a self-hosted Claude Managed Agents sandbox. A clone that was attempted and failed leaves a `session.error` event stating why, so address that reason if you find one. With no error recorded and a custom sandbox image in use, the cloning step itself may be absent. Make sure the image launches `cma-with-repositories` ahead of the worker, the process that executes tools.